`satisfied` and `needs_revision` are two values of `result` on the `span.outcome_evaluation_end` event in Claude Managed Agents (beta), which the grader's scoring of an iteration produces. With `satisfied`, the outcome is over: the value is terminal for that outcome, and the session moves to `idle`. With `needs_revision`, the loop continues and the agent begins another iteration on the artifact.